Code Review, the Claude Code feature, surfaced a pre-existing bug during early access on a ZFS encryption refactor in TrueNAS's open-source middleware, Anthropic reported. The bug was in adjacent code: a type mismatch that was silently wiping the encryption key cache on every sync. Anthropic described it as a latent issue in code that the pull request happened to touch.